A suffix such as `| MSDK | And` on a Zoom Meeting SDK Android docs page title does not mean the API behaves differently. It is an artifact that appears on some titles and reflects doc-generation inconsistencies. The Zoom plugin for Claude, kept in the anthropics/knowledge-work-plugins repository, makes this point among the contradiction and drift notes of its Meeting SDK Android versioning and compatibility reference.